Will a 600k-word archive fit into one request to Claude Opus 5.6? By the rough estimate, no: the capacity is about 555k words, or 2.5M Unicode characters, and the same holds for Claude Fable 5.2, Claude Sonnet 5.6 and Claude Haiku 5.5. A developer who expects around 750k words is using the figure for models that predate the tokenizer introduced with Claude Opus 4.7. The 555k number is what a 1M-token context window holds on that current tokenizer.